**What do I need to set up the OpenAlex connector in Claude, and who pays for the usage?**

You need an OpenAlex account, which is free, and you sign in with it to use the connector. From then on, the connector runs on your own OpenAlex API budget. That budget includes $1 of usage per day at no charge. If you need more than the free daily amount, additional capacity is available through prepaid usage or a plan. The connector gives Claude access to OpenAlex, the open index of scholarly research maintained by the nonprofit OurResearch.